False positives are not a reason to drop a merge-blocking security check, in Anthropic's view; when they make the check impractical, the check should stay and the tooling should be addressed. The check in question is static analysis plus AI-assisted code review running in continuous integration, with merges stopped whenever a finding is high-confidence. Three levels of rigor for what counts as "passing" are set out in the OWASP Application Security Verification Standard. Anthropic gives this advice in "Preparing your security program for AI-accelerated offense."